Trying a Claude API feature that is still in beta changes three things in a request made with the Anthropic Rust SDK (also a beta release): the types, the params and the call path. This request opts in to `AnthropicBeta::ContextManagement2025_06_27`:

```rust
let params = MessageCreateParams::builder()
    .model(Model::ClaudeOpus5_6)
    .max_tokens(1024)
    .messages([BetaMessageParam::user("Hello, Claude")])
    .add_beta(AnthropicBeta::ContextManagement2025_06_27)
    .build();
let message = client.beta().messages().create(params).await?;
```

The types come from `anthropic::types::beta`, the builder identifies the beta through `add_beta()`, and the request is sent through `client.beta()`.